**I'm new on the support team. We found a workaround for an issue I escalated last week, and I've been told to de-escalate it. What am I supposed to do?**

The customer-escalation skill in Anthropic's customer-support plugin sets out four steps for de-escalating, which means taking an issue back out of escalated status. Tell the team you escalated to, which might be engineering, product or another group. Update the ticket with the resolution, and inform the customer of that resolution as well. Finally, document what was learned so that it is available for future reference. Your situation qualifies, because the skill counts a workaround that unblocks the customer as a reason to de-escalate.